**Can I send a user message with the credential from the agent's environment?**

*I tried posting a `user.message` to my Claude Managed Agents session with async tools (beta), reusing the credential that Anthropic issued to the agent's environment. I thought any working credential would do, but the request was refused.*

That credential is the problem. The API can reject a `user.message` event when the request authenticates with a credential that Anthropic issued to the agent's environment. The same goes for a credential that Anthropic limited to one session.

The status is either 403 or 400, so your error handling should expect both for this cause. To fix it, move the send: have your own application post the `user.message`.